Hours derived in Autodesk Fusion fall back on library defaults when a plant has given Claude for Manufacturing no cutting data, and the `quote-build` skill regards those hours as first-principles and labels them so. A plant avoids this by supplying one of two things in its profile. One is the material table of cutting figures. The other, for plants that keep this information in Fusion, is a line naming the library in place of the table: `Fusion tool library: <name>`.